A company whose organizations already take part in Anthropic access programs should report those programs to its account team or to Anthropic support, because some of them conflict with the program it is applying for. Participation in the Cyber Verification Program causes no such conflict: it can be combined with the beta Enterprise Frontier Safeguards (EFS) program.